**So many IDs in the federation rule setup. fdis_, fdrl_, svac_... which is which?**

In the Claude API's example for Create Federation Rule (`POST /v1/organizations/federation_rules`), each tagged ID starts with a prefix that tells you what it refers to. `fdis_` marks a federation issuer and goes in `issuer_id`. `svac_` marks a service account and goes in `target.service_account_id`. `wrkspc_` marks a workspace and goes in `workspace_id`. Those three are values you send. `fdrl_` marks the federation rule itself and comes back as `id` in the response once the rule is created, for example `fdrl_01SDCCSbTxrXDpWc1phhtcfK`. The two easiest to confuse are `fdis_` (issuer) and `fdrl_` (rule).